For tax-loss harvesting in TRES Finance, the useful approach is to dispose of the highest-cost lots first so that realized losses are maximized, and that strategy is MAX_LOSSES. The reverse order, lowest-cost lots first, maximizes realized gains and is called MAX_GAINS. Organizations using impairment write-downs can get first-in, first-out (FIFO) ordering with impairment accounting support by choosing FIFO_IMPAIRMENT. These descriptions come from tres-cost-basis, a skill in the TRES Finance plugin for Claude Code.